**Recipe: sentence-level citations over search results (Python SDK, Claude API)**

*Situation.* A retrieval-augmented generation (RAG) step returns passages from a bicycle repair handbook. You want Claude's citations, the pointers from claims to supporting passages, to land on particular sentences within those passages.

*Method.* Wrap every retrieved chunk in its own plain text document.

```python
import anthropic

client = anthropic.Anthropic()

chunks = [
    "Wipe the chain with a rag. Oil each link afterward.",
    "Check the brake pads for wear. Replace thin pads.",
]

content = [
    {
        "type": "document",
        "source": {"type": "text", "media_type": "text/plain", "data": chunk},
        "citations": {"enabled": True},
    }
    for chunk in chunks
]
content.append({"type": "text", "text": "How do I care for the chain?"})

response = client.messages.create(
    model="claude-opus-5-6",
    max_tokens=1024,
    messages=[{"role": "user", "content": content}],
)
print(response)
```

*How it is assembled.* The `source` object marks plain text through `"type": "text"` and `"media_type": "text/plain"`, and `"data"` holds the chunk. `"citations": {"enabled": True}` sits at the top level of each document block, which is also where the optional `title` and `context` fields would go. A separate text block in the same user message carries the question.

*Why plain text fits.* Citations accepts three formats. PDFs and plain text are split into sentences automatically by default, while custom content blocks are taken exactly as sent. Sentence splitting is what allows "Oil each link afterward." to be cited without the sentence before it.

*Variation.* If the retrieved chunks should not be split any further, or you want to decide the extra splits yourself, put them in custom content document(s) instead.